**Two frontmatter questions for Claude Code: why is my agent name with a colon rejected, and can I write `yes` instead of `true`?**

Both answers trace to Claude Code 2.1.218. Agent markdown files began rejecting agent names that contain `:`, because that character is reserved for plugin namespacing. Pick a name without a colon.

For booleans in skill and plugin frontmatter, the release added `yes`, `no`, `on`, `off`, `1` and `0` as accepted values alongside `true` and `false`. The added values are case-insensitive, so `yes` and `YES` are both accepted there.